**Q: What goes in `{bundle_id}` for the Claude Tag repositories endpoint? The bundle's name?**

It takes the identifier, not a name. The beta Claude API endpoint Get Bundle Repositories has a single path parameter, `bundle_id`, which is a string holding the Claude Tag Bundle's identifier. These identifiers begin with the prefix `capp_`, as in `capp_011CZkZjLP1cWxj5EtMmdgbq`. With that value filled in, the request path looks like this:

```
GET /v1/organizations/claude_tag/bundles/capp_011CZkZjLP1cWxj5EtMmdgbq/repositories
```

If the value you have does not start with `capp_`, it is not a Bundle identifier. The call returns the GitHub repositories to which that Bundle grants Claude write or read-only access.